An agency runs a C# service that drafts marketing copy. Most requests belong to one workspace, but a single campaign has to go out under a different workspace id. The developer does not want the shared client altered, since the rest of the service depends on its current headers.

`WithOptions` in the Claude C# SDK fits this case. It returns a copy of an `AnthropicClient` with modified options and leaves the original client unchanged. Setting `ExtraHeaders`, the dictionary of headers sent on every request, gives the copy its own workspace header.

```csharp
var otherWorkspace = client.WithOptions(options => options with
{
    ExtraHeaders = new Dictionary<string, string> { ["anthropic-workspace-id"] = "wrkspc_other" },
});

var message = await otherWorkspace.Messages.Create(new MessageCreateParams
{
    Model = "claude-opus-5-6",
    MaxTokens = 1024,
    Messages = [new UserMessageParam { Content = "Hello" }],
});
```

Campaign requests go through `otherWorkspace`, while everything else keeps using `client`.